A person returning to an earlier exchange with Claude on a consumer plan will still find it, because prompts and conversations are kept available in the dashboard for viewing. If they would rather not keep a particular chat, the decision to delete it is theirs. Free Claude.ai and the Claude Pro plan are examples of the consumer offerings that work this way, and the stored record in the dashboard is the user's conversation history.